A script that resends Plugins API uploads in a tight, endless loop can pile up identical versions on Claude Platform, and a single version cannot be deleted. Two controls apply while you work out whether an upload was stored. Put a backoff wait between uploads, and set a limit of your own on how far the resending goes. When that limit arrives, the script should halt, and you should contact support, quoting the `request_id`.